**Keeping your standards after a good Claude Cowork session**

Once an engagement survey task in Claude Cowork has produced the result you want, that work can be kept for future runs. One option is to ask Claude to turn what has been done in the task so far into a new skill. The other is to ask it to "edit the /org-planning skill with my feedback," which adapts the Human Resources plugin's version to your practices. Either way takes a few minutes of conversation, and it fits how plugin skills are intended: as starting points to customize.